**Seedlings in an aerial photo: how many, and where?**

A grower sends Claude Sonnet 5.6 an overhead shot of a nursery bed and asks for the number of seedlings plus the position of each gap. The total should be read as an estimate, since many tiny objects are especially hard to count exactly. The positions are approximate as well and should be checked against the photo before anyone relies on them. These two cautions correspond to the counting and spatial reasoning limitations of Claude vision.